**My threaded requests suddenly got big again: the Claude SDK helper uploads the entire conversation each turn since a fallback kicked in. Is it broken?**

That is expected behavior. With message threads (beta) and server-side fallback on the Claude API, turns written by a fallback model are never stored, so there is nothing to continue from. For as long as the fallback model keeps answering, the SDK thread helper sends a new create request with the full conversation on each turn. Once the model you requested produces a response, the helper returns to small continue requests.

You can instead settle on the fallback model. Start a new thread from the helper's params (`thread.params` in Python), set `model` to the one named in the `fallback_message` entry of `usage.iterations`, and omit `fallbacks`. Use parameters that this model accepts.